# Worked example: reading the reason in `Sandbox settings not changed`

Two developers each try to change a Bash sandboxing setting with the `/sandbox` command in Claude Code. Bash sandboxing confines Claude's shell commands, limiting where they write and which hosts they reach. Both developers see `Sandbox settings not changed`, yet they need different fixes.

The message has the same meaning for both of them: Claude Code tried to save the `/sandbox` change to `.claude/settings.local.json` and the save failed. What separates the cases is the reason that the error message gives.

## Priya's case

The reason in Priya's error begins with `Invalid JSON syntax in settings file`. This wording points to the contents of the file. She opens `.claude/settings.local.json` and repairs the JSON, which is the fix for this reason.

## Tomás's case

The reason in Tomás's error says nothing about invalid JSON. For any reason other than the JSON one, there are two ways forward:

1. Restart Claude Code in a folder that he can write to.
2. Set the `sandbox` keys himself in `~/.claude/settings.json`.

Tomás wants to keep working in his current folder, so he picks the second option and puts the `sandbox` keys in `~/.claude/settings.json`.

## The two files side by side

| File | Role |
| :- | :- |
| `.claude/settings.local.json` | Where `/sandbox` saves changes, and the file to repair when the reason starts with `Invalid JSON syntax in settings file` |
| `~/.claude/settings.json` | A place to set the `sandbox` keys when the save fails for another reason |